Drafting a follow-up email, pulling out action items or getting an AI summary from a voice recording can be done by talking to Claude in natural conversation, and so can reading transcripts and browsing a library of recordings. These abilities are claimed in the Claude marketplace listing for Plaud, the plugin that connects Plaud AI voice recordings to Claude.